Some work has to continue after a conversation with Claude is over, such as adding each new lead to a CRM as it arrives. An automation of this kind can be set off by an event trigger, by a schedule, or by a webhook, and ending the chat does not stop it. In the Claude marketplace listing for the Zapier connector, these automations are called Zaps.